A private equity associate is modeling a manufacturer that plans to buy machines, take out a loan, repay an older one, sell shares and pay its owners. He needs to place each movement of money with the right sign.

The 3-statement-model skill's formula reference, in Anthropic's anthropics/financial-services repository, divides them between two parts of the cash flow statement:

```
CASH FROM INVESTING (CFI)
  - CapEx (LINK: DA schedule)
  = CFI

CASH FROM FINANCING (CFF)
  + Debt Issuance (LINK: Debt)
  - Debt Repayment (LINK: Debt)
  + Equity Issuance (LINK: BS Common Stock/APIC)
  - Dividends (LINK: RE schedule)
  = CFF
```

The machines are capital expenditure, so CFI is minus CapEx, linked to the depreciation and amortization (DA) schedule. The new loan and the repayment both link to the debt schedule. The share sale links to Common Stock/APIC (additional paid-in capital) on the balance sheet (BS), and dividends link to the retained earnings (RE) schedule.